**Catching sudden changes in Claude Code usage**

A sudden jump in cost, token consumption that looks out of pattern, and particular users starting a large number of sessions are the situations teams commonly alert on when they monitor Claude Code across an organization. Each of these alerts is built on the metrics that Claude Code exports through OpenTelemetry (OTel), the telemetry export that is switched on with this environment variable and then pointed at an exporter:

```bash
export CLAUDE_CODE_ENABLE_TELEMETRY=1
```